A relationship manager can't find a fund's payment dates or terms in any of his firm's platforms. He suspects they are sitting in paperwork saved in the firm's files.

The `alts-brief` skill in Anthropic's Claude for Financial Advisors plugin accounts for this. If the firm's document store is connected, Claude is told to find its tools, in its own tool list or with `ToolSearch` by the product's own name, and to offer a search for the household's fund documents. These include capital call notices, subscription agreements, K-1s and quarterly letters, which often carry terms and dates the platforms don't expose.

The search is additive. If no document store is connected, or a search finds nothing, the skill says so in one line and continues. The brief is never blocked or delayed on document search.